Consider an eval of a Claude-powered app in which cases for one language or one provider score poorly no matter which feature the latest round addressed. Related symptoms are a review finding that comes back round after round, and transcripts where the needed material was present in the tuned artifact yet went unreached by the model. All three point to how the artifact is organized, and hill-climbing categorization labels these failures structural.